**Preserved thinking's recompute-and-match step**

Preserved thinking, as enforced by the Claude API on models like Claude Fable 5.2 and Opus 5.5, works by recomputation. A transcript with `thinking` blocks arrives, the API rebuilds the conversation record (the `system` prompt, the `tools` and the messages before each block) from the request exactly as sent, and that record must match the block's `signature`. A distinct test, the model check, settles whether the model now handling the request is able to read the block at all.